# Postmortem: a connector approval count that was wrong in both directions

**Summary.** A Claude Enterprise team reported monthly connector-request outcomes by counting Activity Feed events of type `admin_connector_request_resolved`. The totals didn't match what administrators remembered deciding.

**How the report worked.** Using a key with `read:compliance_activities` (`read:org_audit` also grants feed access), it counted `decision` values of `approved` as approvals and `denied` as denials.

**Findings.**

- *Denials were always zero.* The feed records a denial, by a key or by an owner, as `dismissed`. The word `denied` is a request status in the Admin API's Connectors API, a Claude Enterprise beta that organizations with HIPAA readiness enabled can't use.
- *Owner approvals were missing.* An owner approves a request in claude.ai by adding the connector, and that normally logs `mcp_server_created` alone. The same activity is logged when a key's approval adds the connector, so it can't simply be added to the approval total.
- *Some "approvals" were unblocks.* Removing a block (a bar on requesting a connector) on its own produces `approved` with a `resolved_count` of `0`. That field is the number of waiting members the decision answered. Setting a block produces `dismissed`, and the activity never states that a block changed.
- *Joins to the connector table failed.* The activity's `mcp_server_id` refers to the requested directory connector, not to a connector's `id`, and decisions made in claude.ai can carry an older identifier.
- *One scripted write was absent.* Approvals, denials and block changes made with an Enterprise Admin API key are recorded in the key's organization, with the key as an `api_actor`. A write that changes nothing is not recorded.

**Fix.** The report now matches `dismissed`, lists `mcp_server_created` events separately, and flags `approved` events with a zero count for manual review.